Product managers for a locksmith training course want a monthly chart of why lessons get declined by the first model and passed to another. An intern has been reading prompts by hand and labeling each with a guessed reason.

Hand labels aren't needed when the course uses server-side fallback, the beta Claude API feature (header `server-side-fallback-2026-07-01`) that retries a refused request on another model. The response's `fallback` blocks give the category of each refusal, so the chart can count the categories straight from those blocks.

Some turns answered by a fallback model carry no `fallback` block at all. In that case sticky routing sent the turn directly to the fallback model and no model declined, which leaves no refusal to count. Such a turn is identified by its `fallback_message` entry in `usage.iterations`.